Noor looks after her company's central log search and has been asked to bring in the output of the Claude apps gateway, the service that developers sign in to for Claude Code. Capturing standard output was her first plan, and she wants to know what the records look like.

The gateway writes its two log streams to stderr, so that is the stream to collect. The first consists of audit events, written as single-line JSON, one per security-relevant event. Noor collects them by piping stderr to her log aggregator. The second consists of operational logs, which are human-readable lines prefixed with `[gateway]` that cover boot, warnings, and upstream errors.

The `CLAUDE_GATEWAY_LOG_LEVEL` environment variable changes how much the operational log records, with `info` as the default. Audit events are emitted at every level.